Six config values make up the minimal join that the partner-built Zoom plugin for Claude (in anthropics/knowledge-work-plugins) shows for the Zoom Video SDK on React Native. The app supplies a session name, a Video SDK JWT, a user name, audio settings, video settings and an idle timeout. These go into a single object under the keys `sessionName`, `token`, `userName`, `audioOptions`, `videoOptions` and `sessionIdleTimeoutMins`, and the method that receives the object is `zoom.joinSession`, called with `await`:

```ts
await zoom.joinSession({
  sessionName: 'my-session',
  token: '<VIDEO_SDK_JWT>',
  userName: 'Mobile User',
  audioOptions: { connect: true, mute: false },
  videoOptions: { localVideoOn: true },
  sessionIdleTimeoutMins: 40,
});
```